**Surely it's only foreign keys that get blocked in limited sandboxes?**

*As I understand it, the Managed Agents sandbox restrictions target credentials from other organizations. We only use our own key, so nothing can fail. Correct?*

Only partly. In Claude Managed Agents (beta, header `managed-agents-2026-04-01`), two things determine whether a Claude API call from a cloud sandbox with `limited` networking fails: what the call does, and which Claude organization owns its API key. One group of calls fails only when another organization owns the key, meaning any organization other than the one running the session. Reading a session belongs there. A second group fails with a key from any organization, your own included, and deleting a memory store is an example. Using your own key spares you the first group but leaves you exposed to the second.